A tool call must be unable to get at two things in any cloud-platform deployment of self-hosted sandboxes for the Claude Managed Agents beta: the cloud metadata server and the cloud credentials held by the worker. Choose where tool calls execute with both restrictions in mind, whichever cloud platform is in use. Those credentials matter because they are how the worker proves its identity there. It uses them instead of `ANTHROPIC_ENVIRONMENT_KEY`, the environment service key that otherwise authorizes polling the work queue and submitting results.